# Sharing Claude Artifacts: The Basic Model

Every Claude artifact begins as private to the person who made it. That holds on every plan and for every place artifacts are made: in a chat, from a template, or in Claude Code. Nobody else gets access until the creator shares it. Home screen widgets, which are in beta, can't be shared at all.

The available sharing options depend on the plan. Sharing with anyone who has the link is offered on Free, Pro, Max, Ultra, Team and Enterprise. Free carries two conditions: link sharing covers only docs, slides and sheets, and the account must be at least 30 days old. Team and Enterprise add sharing with everyone in the organization or with specific people in it. Sharing with groups belongs to Enterprise alone.

On Team and Enterprise plans, an owner decides whether users can share artifacts outside the organization. A Team plan has two starting positions worth remembering. Email invitations outside the organization start on. External sharing starts off, except when the Team was created by upgrading a Pro, Max or Ultra account in place.

Two older kinds of artifact behave differently. Legacy artifacts, which were made in a chat, show "Publish" or "Share & copy link" where other artifacts show "Share." Live artifacts are Cowork artifacts made before August 19, 2026, and they follow their own sharing rules.